A team that built its design systems in standalone Claude Design at claude.ai/design, which is closing, can bring them into Claude by migrating them instead of rebuilding them. Until that migration happens, Claude can't use those design systems in conversations. They are easy to spot in Settings > Design systems, where each one carries a Standalone tag. Claude's design systems feature is a beta for Pro, Max, Ultra, Team and Enterprise plans and doesn't extend to the Free plan.